Stream-before-send is the ordering rule for watching a Claude Managed Agents session (beta) from Anthropic's `ant` CLI. It says to start `ant beta:sessions:events stream` first and only afterwards post the kickoff message with `ant beta:sessions:events send`. The rule exists because the stream command delivers only those events that are emitted after the stream has opened. With the two commands reversed, whatever the session emits between the send and the opening of the stream never shows up on that stream.